**Five mistaken beliefs about building on Claude Platform, corrected**

*"Tools run the same way whichever path I pick."* They do not. Tool execution, the running of the tools an agent uses, depends on the build path. Developers on the Messages API run their own tools. The Claude Agent SDK provides tool execution in a process the developer operates. With Claude Managed Agents, Anthropic hosts it.

*"The Claude Agent SDK is the hosted option."* Hosting belongs to Claude Managed Agents. The confusion is understandable, since both paths save you from writing tool execution and the agent loop (the cycle that carries an agent through its task). An Agent SDK agent, however, lives in a process that you operate.

*"The commerce agent guide commits me to one build path."* Its open-source blueprint runs on the Messages API, on the Claude Agent SDK, and on Claude Managed Agents. It is also not limited to shoppers: it covers merchant agents as well as shopping agents.

*"Anthropic has a single guide for customer support."* There are two, with separate aims. Ticket routing gives best practices for classifying support tickets and routing them at scale. Customer support agent explains how to build intelligent, context-aware chatbots that improve support interactions.

*"The use-case guides only deal with support and retail."* Legal work has a guide too. Legal summarization shows how to have Claude summarize legal documents in order to extract their key information and make research faster.